"I asked for raw output, so why is my filter no longer looking at each agent?" The question comes from a developer of a podcast-transcription service who listed agents with `--format raw` in the `ant` CLI, the Claude API's command-line tool, hoping for names without quotation marks.

Two similarly named options do different jobs. `--format raw` prints the raw JSON bytes of the response body and skips auto-pagination. On a list endpoint it also points `--transform`, the GJSON filter, at the pagination envelope (the wrapper around the items) instead of at each item.

`--raw-output`, or `-r`, is the one that removes JSON quotes from string results, the way `jq -r` does. With `--format yaml --raw-output`, the selected strings print as plain lines:

```bash
ant beta:agents list --transform name --format yaml --raw-output
```

Agents are in beta.